Two engineers at an insurance software firm compare notes about Claude Code. Nadia sees this beside one of her tool connections:

```
✘ Blocked by enterprise managed policy
```

Her colleague Ravi configured a different server, and it appears in neither `claude mcp list` nor `claude mcp get`.

Nadia's status marks an MCP (Model Context Protocol) server that one of the organization's policies refuses. It reports a configuration decision, so `claude mcp get <name>` prints it without connecting. Her next step is to ask the administrator which policy blocks the server.

Ravi's missing server may also be a policy matter. A server blocked by an allowlist, a denylist, or another restriction in managed MCP configuration is hidden from both `claude mcp list` and `claude mcp get` rather than shown with the blocked status, so he takes his question to the administrator too.